Get RBAC Group Claude Code Managed Settings is the beta Claude API endpoint that retrieves the Claude Code managed settings of one RBAC (role-based access control) Group. It uses the GET method, and the group is identified in the path by `{rbac_group_id}`:

```
GET /v1/organizations/claude_code/managed_settings/rbac_groups/{rbac_group_id}
```